**Our Slack thread has one discussion I want to carry on in a fresh thread with Claude. Do I ask it to "start a new thread" the way people do for lists of tasks?**

Use the `!fork` command for that. In Claude Tag, `!fork` is the way to continue one existing discussion in a new Slack thread.

Asking Claude to open one thread per task is a different pattern, called fan-out. It fits a list of several independent tasks: Claude posts a top-level message for each task in the same channel and works under each message in a separate session. To choose between them, look at what you have. A single discussion that should continue elsewhere calls for `!fork`, and several unrelated tasks call for fan-out.